**Two reasons a report by project tag is rejected**

An organization that lacks access to project tags gets its project tag report rejected by the Usage and Cost Analytics API, a beta feature with the header `analytics-usage-cost-2026-08-24`. Rejection also follows when the request groups by a tag key that nobody in the organization has created. Both cases come back as a `400` error. For the first, check who has access to project tags. For the second, open https://claude.ai/admin-settings/tags and match the key against the tag's name.